**I'm new to computer vision and my training data is a bit of a mess. Can the FiftyOne plugin for Claude help me clean it up, and what does it look at?**

It can. Among the FiftyOne plugin's core data skills is an 8-phase dataset curation pipeline. According to the plugin's listing in the Claude plugin marketplace, the pipeline covers quality checks, duplicate removal, class balance analysis, annotation audits and train/val/test splitting. You ask for curation in natural language, and the listing's example prompt is "Curate my dataset for training". FiftyOne is the open-source platform by Voxel51, and the plugin needs the FiftyOne MCP Server (`fiftyone-mcp`) running for dataset operations like this one.